**Questions and Answers on the PointOne Connector's Tool Set**

*What does the connector connect?*
It links Claude to PointOne, a timekeeping and billing-compliance platform for law firms, through tools, which are named actions that Claude can call.

*How many tools are there, and what are they called?*
There are 16. In alphabetical order they are `create_time_entries`, `delete_time_entry`, `get_active_timer`, `get_compliance_results`, `get_time_summary`, `get_user_info`, `list_codes`, `list_compliance_results`, `list_time_entries`, `list_timekeepers`, `release_time_entries`, `search_clients_matters`, `search_rules`, `start_timer`, `stop_timer`, and `update_time_entry`.

*Which of them concern timers?*
Three do: `start_timer`, `stop_timer`, and `get_active_timer`.

*Which concern time entries?*
Five tools make up that group, namely `create_time_entries`, `list_time_entries`, `update_time_entry`, `delete_time_entry`, and `release_time_entries`.

*Can someone get a summary for the entire firm?*
PointOne's listing in the Claude marketplace gives that ability to authorized administrators, who can request firm-wide summaries through the connector.

*Does having a tool available mean that any signed-in person can use it on any record?*
No. The listing states that all actions remain subject to four things: the permissions of the user, the settings of the firm, ownership restrictions, and ethical walls. An ethical wall keeps designated people in a firm separated from certain clients or matters. A call to `update_time_entry` or `search_clients_matters` is bound by those controls, and so is an administrator's firm-wide summary request.